# Questions and answers: backing out and going back in Claude Code

**Does `/clear` throw away my earlier prompts?**
No. `/clear` begins a new session, and Up-arrow recall then shows that session's prompts ahead of prompts from earlier sessions. The previous conversation is also kept and can be resumed.

**After `/clear`, can I search only the current session?**
In fullscreen rendering you can. `Ctrl+R` opens a search dialog, where `Ctrl+S` rotates the scope among this session, this project, and all projects. The classic renderer's inline search has one scope, which is prompts from all projects.

**How do I step through results?**
In the classic inline search, type your query and the current match fills the prompt input. Each further `Ctrl+R` moves to an older match. In the fullscreen dialog, type to filter and use `Up` and `Down`, while a preview pane displays the beginning of the highlighted entry.

**What does `Esc` do?**
It depends on where you are:

- In the fullscreen dialog, it cancels the search.
- In the classic inline search, it accepts the match so you can keep editing, just as `Tab` does.
- In vim editor mode, while you type your own answer in the `Other` row of a question Claude asks, two presses cancel the question. Binding another key to cancel the question gives you a single press.

**How do I abandon the inline search?**
Press `Ctrl+C`, which cancels and brings back your original input. `Backspace` on an empty search cancels too.

**Will `Enter` send the match?**
In the inline search it does: the match is accepted and executed immediately. In the fullscreen dialog, `Enter` and `Tab` both place the match in the prompt input.